"Frame Rate Too Low" is one of the common issues listed in the Zoom plugin's Send Raw Video example for the Windows Video SDK, found in anthropics/knowledge-work-plugins. It concerns injected video, meaning custom frames sent into a session as a virtual camera. The example puts the cause down to frame generation running slower than the frame rate, and it offers two remedies: optimize the frame generation, or reduce the resolution.